**A short question about an already cached novel**

A reader asks a 50-token question about a novel whose 100,000 tokens are already in the Claude prompt cache, with the cache breakpoint set before the question. The Claude API processes 100,050 input tokens for this call. In the usage report, the question alone appears as `input_tokens` 50. Since no new content is written to the cache, `cache_creation_input_tokens` is 0. The novel, retrieved from the cache, appears as `cache_read_input_tokens` 100,000.